Continuing a conversation after Claude used an Anthropic-run server tool alongside one of your own client tools requires no special history format in the Claude API. Record the exchange as it happened: the response that made the calls under the `assistant` role, then your `tool_result` user message, then the response that followed under another `assistant` role. All three stay, in that sequence, in the `messages` array of subsequent requests, just as in an ordinary tool-use exchange.